**Case study: how Bain & Company deployed Claude internally**

Bain & Company gave all 19,000 of its employees access to Claude, Anthropic's AI, as one part of the firm's suite of AI platforms and tools. The deployment covered both client work and internal operations. When Bain and Anthropic announced their partnership on August 25, 2026, they described it as building on this rollout, which now serves as a reference point for how Bain advises clients on enterprise deployments.

Bain's teams use five Claude products: Claude.ai, Claude Cowork, Claude Code, Claude for Excel, and Claude for Microsoft 365. With them, teams build and test complex models, conduct research, pressure-test inputs and assumptions, and explore multiple business scenarios.

Uptake was fast. During the pilot phase alone, more than 7,000 Bain employees were actively working with Claude within a few weeks of getting access. Among pilot participants, more than two-thirds adopted Claude for Excel. That share applies to people in the pilot, not to the full workforce of 19,000.

Access came with enablement and governance. Staff received onboarding materials, trainings and webinars, along with expert support, and Bain followed user experience and feedback through ongoing surveys. When Bain advises clients on their own deployments, it points to this structure, rather than to access alone.